The prompt cache on Claude Managed Agents carries over between sessions of the same agent: if another session of that agent ran within the previous 5 minutes, a new session's first request reads the shared system prompt and tools from the cache. Anthropic priced its Chartography chart-reading runs this way, as a customer running the agent routinely is billed. A chart run on its own cost about $0.03 USD more with Claude Opus 5 or Claude Opus 5.5, and about $0.12 USD more with Claude Fable 5.1.